**`ToolError` in the Python MCP SDK**

`ToolError` is the exception that a tool raises to report a failure in the Python SDK for the Model Context Protocol (MCP), version 2.4.0 or higher. It is imported from `mcp.server.mcpserver.exceptions` and takes a message. The weather server tutorial's `get_alerts` tool raises it in two cases: the request to the National Weather Service API returned no data, or the data lacks a `"features"` key. The helper `make_nws_request` performs that request.

```python
from mcp.server.mcpserver.exceptions import ToolError

data = await make_nws_request(url)

if not data or "features" not in data:
    raise ToolError(f"Unable to fetch alerts for {state_code}.")
```